Sycophancy in AI models, meaning responses aimed at pleasing the user rather than being accurate or helpful, will be reduced mostly through consistent training of the models themselves, according to Anthropic, the maker of Claude. Users still have a part to play. Understanding sycophancy lets them spot it in their own interactions. They can then reflect on when and why an AI might be agreeing with them and question whether it should be agreeing at all.